A read-only project chat showing **Project chats are turned off** in Claude Desktop on third-party (3P) doesn't mean the project's activity has ended. Running threads carry on, the user still has every project and task, and scheduled tasks go on running. Those can be stopped with `scheduledTasksEnabled` set to `false`, though that ends every scheduled task. The message appears after an administrator who had enabled project chats switches `projectCoordinatorEnabled` back off.